A podcast production tool stopped receiving any word from its Claude Managed Agents sessions over the weekend. The handler code hasn't changed, yet the request log is empty. The on-call developer needs to know why, and whether the missing messages will come through after a fix.

The endpoint may have been auto-disabled. Managed Agents webhooks have three triggers for this: a `3xx` response, a URL that resolves to a non-public IP at connect time, and continuous delivery failure for a sustained period. The first two act immediately. Each trigger sets `disabled_reason`, which identifies the problem to fix.

All three are reversible from the Console, where endpoints live under Manage -> Webhooks. Events emitted while the endpoint was disabled are not replayed, though. After fixing the cause and re-enabling the endpoint, he should list or fetch the weekend's sessions to bring the tool's records up to date.